The engineering manager of a freight-quoting service is drafting next year's roadmap. The quote engine calls Claude Opus 5.5, and she needs to know how long the team can leave it alone before a model swap has to appear on the calendar.

Anthropic publishes a retirement commitment for the model: Claude Opus 5.5 (`claude-opus-5-5`) will be retired no sooner than September 22, 2027. That date falls exactly one year after its release on September 22, 2026. It marks the earliest possible retirement rather than a fixed shutdown day.

She can therefore count on Opus 5.5 until September 22, 2027, and should avoid plans that assume it lasts longer. Because the model already has the status "Active (legacy)", a sensible roadmap places the migration to Claude Opus 5.6, the current Opus model, ahead of that date.